**Troubleshooting questions for the computer-use-best-practices demo**

These answers apply to the macOS computer-use demo in Anthropic's claude-quickstarts repository.

**Why does startup raise a `ValueError` after a provider change?**
The advisor tool and server-side autocompaction are beta features available only on the first-party API. If either is enabled while `provider != "anthropic"`, the demo stops with an error naming the conflicting setting. Set that field to `False` or switch the provider.

**What does the advisor do, and is it on?**
It is off unless `enable_advisor_tool` is changed from its default of `false`. When enabled, the executor model running the task can consult a server-side advisor mid-generation. The `advisor_model` field chooses the advisor, with Opus as the default.

**Why is `requirements.txt` not enough for Google Cloud or AWS?**
`cfg.provider` accepts `"anthropic"` (the first-party default), `"vertex"` (through `AnthropicVertex`) and `"bedrock"` (through `AnthropicBedrock`). The two cloud options need optional SDK dependencies that are installed separately, with `pip install "anthropic[vertex]"` or `pip install "anthropic[bedrock]"`.

**Why is the prompt cache missing on every turn?**
Check `image_prune_strategy`. The value `"simple"`, which retains the last N screenshots, is cache-hostile. The default `"interval"` leaves the prefix unchanged for `image_prune_interval` turns, and `"none"` retains every screenshot.

**Which tool results need a `toolset_name` field?**
With the hosted `computer_toolset_20260801` toolset, where each computer action is a member tool, every member's `tool_result` has to repeat the `toolset_name` of its `tool_use` block. Results for ordinary tools must leave the field out. The demo handles this in `_tool_result_block`, which also stamps the `[interrupted by user]` results produced when Ctrl-C interrupts a turn.